A nightly job at an insurance brokerage trims the Claude Enterprise ceiling of anyone who appears to have spent nothing this month. One night it cut a claims analyst who had been working with Claude every day, and no error appeared in the logs.

The job relied on `period_to_date_spend`, the field in the Spend Limits API (Claude Enterprise organizations only) that reports a member's spend so far in the period. It comes back on rows from `GET /v1/organizations/spend_limits/effective`. When the spend reading is temporarily unavailable, the field returns `"0"` instead of failing, so a zero can mean either no spend or no reading.

Treat the value as informational, and don't let a lone `"0"` drive a cap change. For per-member spend reporting across a date range, the cost endpoint of the Usage and Cost Analytics API can group spend by member; it requires the `read:analytics` scope.